**We're rolling out the Entra broker sign-in for Claude Desktop on 3P. What happens on a machine where the broker isn't there or misbehaves? Can users still get in?**

They can if you turn on `browserFallback`, a boolean in the `inferenceIdpOidc` object (available since version 2.7032.0). With the broker flow, where `inferenceIdpAuthFlow` is `broker`, it lets sign-in continue in the system browser when the OS broker is missing or reports a fault.

To set it up, register the redirect URIs of both the broker and browser flows, and leave `resource` unset. Be aware of two effects. After a fallback, the app stores any refresh token that the identity provider returns. And a Conditional Access policy that checks the device can refuse the browser sign-in.